Three contractors wrote the tools for a drone crop-spraying planner, and their naming differs: one wrote `database_query`, another `query_database`. The lead developer is about to rename everything, fearing that Claude will find only one style.

The regex variant of the Claude API's tool search tool (`tool_search_tool_regex_20251119`, on Claude 4.5 and later models such as `claude-opus-5-6`) can cover such variation, because Claude writes case-insensitive Python `re.search()` patterns. Three common forms show the range:

- `"database.*query|query.*database"` uses alternation to match the two words in either order, so both contractors' tools match.
- `"get_.*_data"` uses a wildcard and reaches a family of tools such as `get_user_data` and `get_weather_data`.
- `"weather"`, a plain word, matches any tool name or description containing it.

Claude composes the pattern, not the developer, and the pattern may not exceed 200 characters.